`session.budget_reached` and `session.status_terminated` are two webhooks in Claude Managed Agents (beta) that tell you a session needs attention. The first reports a session that reaches a budget; a Managed Agents budget amount is expressed in cents, so "500" is $5. The second reports a session that terminates. As with other Managed Agents webhooks, verify the signature on each delivery.